`CMA_INFERENCE__METADATA__USER_ID`, or `inference.metadata.user_id` in the settings file, sets the single identifier that goes out as `metadata.user_id` on every model call from a self-hosted Claude Managed Agents server. It applies to the `anthropic` and `foundry` providers, and to `gateway` with `format: anthropic-messages`. The startup log prints the identifier. When the setting is absent, the server sends `cma-server` instead. No option removes `metadata.user_id` from the calls, which means that a provider or proxy that rejects the field causes all model calls to fail.